To have something happen automatically at a particular moment in a Claude Code session, without triggering it by hand, a user attaches it to a point in Claude Code's lifecycle. The action can be a shell command, a request to an HTTP endpoint, a call to an MCP tool, an LLM prompt, or a subagent. Whether the session runs in a cloud session, the Desktop app, an IDE extension or the terminal, this mechanism applies, and Claude Code calls it a hook.